**My logs show empty `thinking` blocks between tool calls in Claude Fable 5.2 responses. What are they, and can I ignore them?**

Those can be the progress updates your users are missing. Between tool calls, Claude Fable 5.2 writes updates about what it found and what it's doing next, and the Claude API returns them as progress-update `thinking` blocks rather than `text` blocks. The `thinking.display` setting decides whether they carry text. Its default is `"omitted"`, which leaves them empty.

If your client renders only `text` blocks, a long agentic turn can look silent even though the model is writing updates. To fill the blocks, set `display` to `"updates"` (beta) or `"summarized"`, and show the ones that contain text.